3D Print Designer, a plugin in the Claude marketplace, produces printer files (STL or 3MF) by way of code. According to the plugin's listing, Claude does three things: it writes the design of the requested part as OpenSCAD code, it checks a picture and the measurements, and it hands the code to the user, who can change it later.